**Q: My `/skills` list is long. Fastest way to move around it with a mouse?**

In Claude Code's fullscreen rendering (research preview), list panels such as `/skills`, `/mcp`, and the Installed list in `/plugin` show a scrollbar when they have more rows than fit. It appears beside the list while the pointer is over it. Click the track to jump to that point, or drag the thumb. This needs Claude Code v2.1.281 or later.

Version v2.1.286 or later adds two more controls. Where the bar has `↑` and `↓` arrows at its ends, click one to scroll a single row, or hold it to keep scrolling. Clicking the `↑ N more` or `↓ N more` row at a list's edge jumps to that end without choosing an option.